**Building dashboards from a warehouse or connected apps in Claude**

To turn a data warehouse or connected apps into a dashboard, a data story, a narrated short video or a letter, a Claude user starts an artifact from the Data template. Readers can see, for every chart, the query behind it and its last refresh time. Team plans have Data enabled by default. Enterprise organizations get it by default from November 20, 2026, unless an admin chooses to enable it earlier.